**Questions and answers on MVB Bank's AI safeguards**

These answers draw on Anthropic's case study of MVB Bank, which uses Claude in "digital workers," reusable automations for routine manual tasks.

*Why does accuracy matter so much in MVB's loan operations?*
The bank works in a highly regulated industry. When staff extracted figures from loan files by hand and typed them into bank systems, a wrong figure risked questions from regulators.

*When was governance put in place?*
It came before the first digital worker was built. The AI team developed it together with Information Security.

*Does a digital worker run without human oversight?*
MVB's rule is that a person is always in the loop when AI is involved.

*What is a confidence threshold?*
Every digital worker has one, and its level is set through testing. Any result that falls short of it is sent to a person for review.

*What protects the data going into the model?*
Thresholds and review cover the model's output, so the team built protections for inputs as well. Joel Hawks, SVP of AI, Automation, and Data, said, "We take protecting our customers' data very seriously, which is why information is anonymized before it ever reaches the model."

*Where do people step in on a loan file?*
There are two points. The Claude-based document-reading worker locates the needed information in a file of any digital format, even under different labels, and a person checks any below-threshold result before anything moves. After a robotic process automation (RPA) worker enters the data into the bank's system, a person reviews the output.